# Component value shapes in the Claude Code plugin manifest

A Claude Code plugin is made of components such as agents, skills, commands, hooks, and servers. The manifest, `plugin.json`, has a key for each kind, and all of these keys share a baseline: they accept a path relative to the plugin root. They differ in what else they allow.

| Keys | Accepted beyond a path |
| :- | :- |
| `agents`, `skills`, `outputStyles`, `workflows`, `experimental.themes` | An array of paths |
| `hooks`, `mcpServers`, `lspServers`, `experimental.monitors` | Inline configuration |
| `mcpServers` | MCP bundle paths and URLs as well |
| `commands` | An array of paths, or an object map |

The first row holds the path-only fields, and the target of the path matters. An `agents` entry must be a `.md` file. A `skills` entry must be a directory, and `"."` names the plugin root. For `outputStyles`, `workflows`, and `experimental.themes`, a file or a directory is equally valid.

```json
{
  "agents": ["./custom-agents/reviewer.md", "./custom-agents/tester.md"],
  "skills": ["./extra-skills/", "."],
  "outputStyles": "./styles/"
}
```

For `commands`, a path refers to a flat `.md` command file or to a directory. The object map works differently: its keys supply command names, placed after the plugin prefix. In a plugin named `deploy-tools`, the key `"about"` yields `/deploy-tools:about`.

Each map entry gets its body from exactly one of `source` or `content` and may carry four optional settings:

- `description` (string): the description shown for the command.
- `argumentHint` (string): a hint displayed after the command name, such as `[file]`.
- `model` (string): the model the command uses by default.
- `allowedTools` (array of strings): the tools it may use without prompting.